**Brainlabs' Managed Agents inside Notion**

Brainlabs, a media agency, was one of the early customers running Managed Agents inside Notion, according to Anthropic's case study. The setup triggers Claude when work changes state. CTO Ben Vincent described it this way: "We use actions. We get them to look at the Notion boards, and when something is happening it fires off to Claude." At the time of the case study, the team was also evaluating the Claude Agent SDK for more complex server-side agents that would sit alongside the Notion-hosted ones.